With a large pile of sales call transcripts and one afternoon free, a founder of a scheduling startup wants to learn how her reps pitch the product and what they say when a rival comes up.

The discover-brand skill in the Brand Voice plugin, which Tribe AI built for Claude Cowork, has three targets when it searches transcripts in Gong, a conversation intelligence platform. The first is company-specific value propositions. The second is phrases that recur across successful calls. The third is calls where competitors are discussed, and the skill gives a reason for these: they reveal positioning. The founder's two questions match those targets. Value propositions and recurring phrases speak to the pitch, while the calls that mention competitors show how the company positions itself.